Months have passed without a single bucket alert at a hiking-route planner, and the developer is about to mark the bucket as "monitored by Anthropic." This bucket receives only Transcripts and Safety Cases.

That label would be unsafe. The `external_storage.failed` and `external_storage.recovered` events of organization webhooks (beta, Claude API) come from Anthropic's daily check of customer-owned storage, which the Admin API calls External Storage. The check covers two kinds of bucket: each one that a workspace uses for Sealed Safety Data, and each one in the `draining` status, meaning that workspaces have stopped using it.

For a bucket that receives only Transcripts and Safety Cases, the events should not be relied on, and a quiet endpoint doesn't show that it is healthy. The developer should sort the team's buckets by what they receive and count on these events only for the covered ones.